`CLAUDE_CODE_DISABLE_BACKGROUND_TASKS=1` turns off all background tasks in Claude Code. It matters for a change made in version 2.1.349 on December 16, 2026, when commands with a long `sleep` began to run instead of being blocked, on every provider. Such commands moved to the background at their timeout or when you sent a message. `PostToolUse` hooks, which run after a tool call, got little or no output from a `sleep` command that moved this way. Setting the variable avoided that, at the cost of every background task.